On Monday, an admin at a farm-records assistant picked a new back-end identity in the Claude Console. Soon after, usage stopped being charged to growers, although nobody had deployed any code.

The missing deployment is part of the cause. The product uses Linked billing (beta, Claude API), which charges customers' own Claude organizations, and the identity is the app's operator service account. Shortly after the operator changes, two kinds of request stop billing customers: those sent with a customer access token the back end already holds, and those made as the earlier service account.

To recover, the back end must authenticate as the new service account. That account must be a member of the app's default workspace, where requests with customers' own tokens run. Each customer whose tokens are used then links again. The new operator can bill linked customers unless operator-only authentication is turned off.